**Bugs, cleanup, behavior and design in one sequence**

Hunting for bugs, tidying the diff, confirming end-to-end behavior and checking UI changes against design guidelines were each handled by a separate skill: /code-review, /simplify, /verify and a custom /design skill, respectively. The last one compares work with a DESIGN.md file and applies only if the change touched UI. Delba de Oliveira reported on July 22, 2026 that members of Anthropic's Claude Code team ran these day to day as a chained verification loop, where each skill calls the next when it ends.